Two nearly identical blocks sit in the Ruby worker behind an open-source project's triage agent. One logs calls to the agent's built-in tools, the other logs calls to a connected MCP server, and only the first ever checks for approval.

Claude Managed Agents reports these as `agent.tool_use` and `agent.mcp_tool_use` events. A Ruby pattern alternative covers both in one branch, where `event.name` gives the tool's name and `event.evaluated_permission` shows whether the call is paused.

```ruby
stream = client.beta.sessions.events.stream_events(session.id)
stream.each do |event|
  case event.type
  in :"agent.tool_use" | :"agent.mcp_tool_use"
    puts "Tool: #{event.name}"
    if event.evaluated_permission == :ask
      # send a user.tool_confirmation for event.id
    end
  else
    # other events
  end
end
```

A value of `:ask` means the call is waiting for an `"allow"` or `"deny"`. If no one is watching the run, the answer is `"deny"`.